A theme park operator has one house rule for Claude: unannounced ride names stay out of staff requests. The rule currently lives on a poster in the break room, and a developer is asked to make it binding at the moment someone presses send.

Inference hooks fit this job, provided the company is a Claude Enterprise organization. The feature enforces policy inline by sending governed prompts to an AI security server for an allow or deny verdict before Claude acts on them. Tool calls go there too when **Validate tool calls** is on, and so, in beta, do details of some uploaded files.

The AI security server is an HTTPS service run by the organization or by its security vendor. Developers build it to evaluate each request, so the ride-name rule becomes code in that service, and a denied request never reaches the model.